All containers at a board-game publisher live in one in-house registry, and the platform lead wants the pieces that link Claude to the playtest tracker there as well. Her draft plan is to copy first and check authenticity later.

The Claude Enterprise MCP tunnel stack can run from your own registry, but the order differs from her draft:

1. Verify the release at its public addresses, before anything is copied.
2. Copy the release by digest, using a tool that preserves the digest, such as `crane copy`.
3. Point the deployment at the copies. Docker Compose uses `PROXY_IMAGE` and `TUNNEL_CLIENT_IMAGE` in `.env`. Helm uses `imagePullSecrets` and the `repository` values under `gateway.image` and `tunnel.client.image`.

Her plan also needs a recurring task, which is to copy the new images before each upgrade.